**Reading isn't always open to lower roles in Terraform**

Read access varies across Claude Managed Agents resources in the Anthropic Terraform provider on the Claude API. A login without a developer role can work with agent memory, meaning the beta types `anthropic_beta_memory_store` and `anthropic_beta_memory`. The same login can't even read a skill, because `anthropic_skill` takes a developer role or higher. Your role also restricts a workspace-scoped personal key, including for skills and for reading environments.